The `zoom-meeting-sdk-ios` skill in the partner-built Zoom plugin for Claude links to `RUNBOOK.md`, which it describes as a "5-minute preflight and debugging checklist." Its "Start Here" list points to further files, among them `concepts/lifecycle-workflow.md`, `concepts/architecture.md`, `examples/join-start-pattern.md`, `references/environment-variables.md`, `references/versioning-and-compatibility.md` and `troubleshooting/common-issues.md`. These cover the lifecycle workflow, the architecture, an example of the join/start pattern, environment variables, versioning and compatibility, and common issues with the Zoom Meeting SDK on iOS.